A monitoring script for a robotics test-writing agent guesses at cut-off advice by checking for a final period, which fails when the advice arrives encrypted. The agent uses the advisor tool (beta, type `advisor_20260301`) on the Claude Messages API, where an executor model consults a stronger advisor model.

A reliable signal exists. When the advisor reaches the cap, the `content` of the `advisor_tool_result` block includes `stop_reason: "max_tokens"`. This holds for `advisor_result` and `advisor_redacted_result` alike, with any advisor model:

```json
{
  "type": "advisor_tool_result",
  "tool_use_id": "srvtoolu_abc123",
  "content": {
    "type": "advisor_redacted_result",
    "encrypted_content": "EqQBCkYIBRgCIiQ3YTAwMjY1Mi1mZjM5LTQ1NGUtODgxNC1kNjNjNTk1ZWI3Y...",
    "stop_reason": "max_tokens"
  }
}
```

The signal shows up only if `max_tokens` is set on the advisor tool definition. On seeing it, the developer can raise the cap or let the executor continue with partial guidance.